`./agents/setup.sh` and `./agents/teardown.sh` manage the resources of Anthropic's road trip planner quickstart for Claude Managed Agents. Re-running the setup script after editing an agent's file changes that agent's model, prompt or tools: `ant apply` publishes a new version, and new trips pick it up. The teardown script archives everything and removes `claude-lock.json`, the file that records the resource IDs.

```bash
./agents/setup.sh
./agents/teardown.sh
```